Is a stock of 140 enough for 2 weeks when weekly sales ran 20, 35 and 61? In this invented case about product MUG-7, a Claude run that thinks only at the start goes straight from the product record to supplier SUP-2, whose lead time is 2 weeks, and answers yes. A second run pauses on the rising sales, rejects an average as too low, makes the identical `get_record` call, and concludes that over 140 units are needed, so a second-week sell-out is likely. The second run uses interleaved thinking, or thinking between tool calls.